The `configs` and `cache_control` parameters of Claude's `computer_toolset_20260801` entry can be combined in a single declaration. In the computer use entry below, `configs` sets `enabled` to `false` for `zoom`, which withholds that member tool in an environment that doesn't implement it. `cache_control` with the type `ephemeral` places a prompt caching breakpoint at the toolset definition.

```json
{
  "type": "computer_toolset_20260801",
  "configs": {
    "zoom": { "enabled": false }
  },
  "cache_control": { "type": "ephemeral" }
}
```